In Claude Managed Agents, `event_delta` events carry pieces of assistant text on a live stream before the finished, buffered `agent.message` event arrives. They come with a prefix guarantee. If a client groups the deltas by `(event_id, index)` and joins their text in the order received, the result is a prefix of `content[index].text` in the buffered event. The guarantee does not promise the whole text, since the server may shed deltas under load. The joined string therefore matches the beginning of the final text but can stop short of its end.